An analyst tool for a retail chain shows a cost next to each weekly sales report. The developer computes it by adding the `list_cost` of every thread that worked on the report, and wonders whether that figure is the whole story. The report is produced by a workflow run in Claude Managed Agents (beta), in which a program written by the agent runs many agents in session threads.

The sum has two known gaps. It leaves out session runtime, and each thread's `list_cost` is rounded separately before it is added. The dashboard should therefore not present that total as the complete charge. To measure the run's usage, the developer can instead add up the token counts in `usage` for the threads with the run's `workflow_run_id`.